**Code review: a stream helper for the Python Claude Agent SDK**

The helper under review, `collect`, comes from the April 2026 Claude Cookbook vulnerability detection notebook. It depends on the package installed by `pip install -U claude-agent-sdk python-dotenv`.

```python
from collections.abc import AsyncIterator
from claude_agent_sdk import (
    AssistantMessage, Message, ResultMessage, TextBlock, ToolUseBlock,
)

async def collect(stream: AsyncIterator[Message]) -> str:
    final = ""
    async for msg in stream:
        if isinstance(msg, AssistantMessage):
            for block in msg.content:
                if isinstance(block, ToolUseBlock):
                    args = str(block.input)
                    args = args if len(args) <= 120 else args[:120] + "...}"
                    print(f" [tool] {block.name} {args}")
                elif isinstance(block, TextBlock) and block.text.strip():
                    final += block.text
        elif isinstance(msg, ResultMessage) and msg.is_error:
            raise RuntimeError(msg.result)
    return final
```

**Parameter type: approved.** `query()` and `ClaudeSDKClient.receive_response()` each return an `AsyncIterator[Message]`, so a single function serves both. The loop needs no explicit exit, because the iterator terminates after a `ResultMessage`.

**Block handling: approved.** For every `AssistantMessage`, the code walks `msg.content`. A `ToolUseBlock` is logged through `block.name` and `block.input`, with the arguments cut at 120 characters. A non-empty `TextBlock` adds `block.text` to the return value.

**Error path: approved.** When a `ResultMessage` has `is_error` set, the helper raises `RuntimeError(msg.result)` and returns no partial text.

**Reason for extracting it.** The notebook runs this loop four times: threat-model bootstrap, threat-model interview, find and triage. Written inline, the `isinstance` ladder would repeat verbatim at each place.

**Imports.** Five SDK names cover the helper. The rest of the notebook also imports `ClaudeAgentOptions`, `ClaudeSDKClient` and `query` from `claude_agent_sdk`.